**I authenticate Claude Code with an API key, and `/desktop` isn't available. What determines whether I can use it?**

Check your version first, then how your requests are routed. For a Claude Console account or an API key, the `/desktop` command, which hands a CLI session over to Claude Desktop, requires Claude Code v2.1.347 or later. It also works from v2.1.339 if feature-flag fetching is on. With either of those sign-ins, the command isn't available through an LLM gateway.

Two setups rule it out entirely. `/desktop` isn't available on a third-party provider (Amazon Bedrock, Google Cloud's Agent Platform, or Microsoft Foundry), and it isn't available in a Claude apps gateway session. The platform limits also still apply: macOS, Windows, or Linux outside WSL.